"We've been stable on the old version for a month. Can we start clearing out stale agent folders again?" The question comes from the lead developer of an insurance-quote comparison site, whose self-hosted Claude Managed Agents deployment went back to release 0.17.0 after a bad upgrade.

The answer is not yet. The automatic clearing is called idle cleanup: it removes a session's `/workspace` files after a set period of inactivity. On 0.17.x or any earlier release, it can delete files that are still needed, so it stays disabled for as long as the deployment runs one of those releases. A month of stability doesn't change that, because the condition ends only with the next upgrade.

Until then, the team keeps an eye on disk space. After upgrading, they copy any files worth keeping before reapplying the limit, since the days without cleanup count as idle time.